An IAM principal using AWS SigV4 to run synchronous inference against one production workspace on Claude Platform on AWS needs few permissions: sending messages, counting tokens, reading and listing models, and reading the workspace. Those map to `CreateInference`, `CountTokens`, `GetModel`, `ListModels`, and `GetWorkspace`. A policy with `"Version": "2012-10-17"` grants them in this sole statement, scoped by workspace ARN:

```json
{
  "Effect": "Allow",
  "Action": [
    "aws-external-anthropic:CreateInference",
    "aws-external-anthropic:CountTokens",
    "aws-external-anthropic:GetModel",
    "aws-external-anthropic:ListModels",
    "aws-external-anthropic:GetWorkspace"
  ],
  "Resource": "arn:aws:aws-external-anthropic:us-west-2:123456789012:workspace/wrkspc_01AbCdEf23GhIj"
}
```